Which call is the user waiting on? If it is the only call, or the first call of a task, there is no earlier history to leave out of the upload, and the wait stays the same. If it is the second call or later in a Claude API conversation, client-observed time to first token (TTFT) can drop by sending just the new messages. A message thread is the feature that allows this.